**Does the Beautiful.ai connector look at the slides it makes, or is spotting layout problems all on me?**

According to its Claude marketplace listing, Beautiful.ai MCP reviews the slides itself. The listing puts it this way: "It checks how each slide renders and fixes what looks wrong." Two steps are described there. The connector, which builds and edits presentations in the chat for the Beautiful.ai plugin, examines the rendered appearance of every slide, and when something appears off it makes a correction. The check is described as applying slide by slide, and the listing attributes both the inspection and the fix to the connector.